Blank cells fill half of the speed write-up for a museum audio-guide script generator that calls the Claude API. The curator who funds the work assumes that the developer simply forgot those ideas.

In a measured latency-optimization search, where many changes (levers) are weighed on an eval, the options table never leaves a skip unexplained. A lever with the status "not tried" always states why, using one of eight reasons:

- doesn't apply here
- not available
- already in the baseline (the current setup)
- not asked for
- small expected gain
- above your cost limit
- out of budget
- needs an eval

If the generator already uses caching, for instance, that row reads "not tried: already in the baseline". "Not available" needs care: it should be confirmed on the lever's freshly fetched page, never on a cached availability list alone, because the eval never gets to correct a skip.